**Q: What actually happens once I add a credential to a Claude Tag Bundle? Which requests get it?**

Sessions that use the Bundle can then reach the credential's hosts and paths with any HTTP method, and Claude Tag adds the credential to those requests. You add one with Create Bundle Credential in Anthropic's beta Organization API:

```
POST /v1/organizations/claude_tag/bundles/{bundle_id}/credentials
```

There are limits in an Anthropic-hosted environment. There, this behavior does not apply to Claude's fetch tool, and it does not apply to API requests and Git operations on GitHub. If your sessions run in an Anthropic-hosted environment, don't expect a Bundle credential to open access for, or be attached to, those kinds of requests.